Kwame runs deployments for a small web agency and wrote a `/deploy` skill for Claude Code at `.claude/skills/deploy/SKILL.md`. He wants teammates to see, next to the command name, which value to supply. His first attempt put `<branch>` in the description, where Claude Code displayed it as `&lt;branch&gt;`.

The `argument-hint` frontmatter field fits this need. Kwame removes the placeholder from the description and adds it on a new line in the YAML block at the top of `SKILL.md`:

```yaml
description: Deploy a branch to staging
argument-hint: <branch>
```

Claude Code shows the hint after the command name.

One check comes first if the same skill is used elsewhere. When a skill is also uploaded to claude.ai or the Skills API, confirm that `argument-hint` is accepted there before adding the field. Writing `[branch]` in the description is the other available fix.